Code Mode in Claude Code keeps Claude's work visible to the user. In this experimental opt-in, Claude writes JavaScript that makes several tool calls in one step, yet the user still sees those tool calls. Pressing Ctrl+O shows the code that Claude wrote. Anthropic described this behavior in the November 12, 2026 changelog entry for the feature, which works in interactive terminal sessions on Claude Opus 5.5, Claude Sonnet 5.5, Claude Haiku 5.5, or Claude Fable 5.2.